Reading call handling settings in Zoom Phone uses a granular OAuth scope with a list-style name: "Get call handling settings" maps to `phone:read:list_call_handling_settings:admin` or `phone:read:list_call_handling_settings:master`. The operations that change settings use the singular resource `call_handling_setting`, with `phone:write:call_handling_setting` for adding, `phone:update:call_handling_setting` for updating and `phone:delete:call_handling_setting` for deleting, each followed by `:admin` or `:master`. The partner-built Zoom plugin for Claude groups these four endpoints under Call Handling in its `granular-scopes.md` reference.